**Our team is adopting Claude Code. How many context files do we need, and should they go in version control or stay local?**

Most teams need only one: `<repo-root>/CLAUDE.md`, placed at the root of the repository. `CLAUDE.md` is the markdown file that Claude Code reads automatically when a session starts, and the project-root copy is the main one. Use it for the project's architecture, conventions and commands.

Commit it to git so that the whole team benefits from it. Individual preferences have a separate place, `~/.claude/CLAUDE.md`, which applies to every project on one person's machine.